Pointing an Anthropic external key config at AWS KMS in Terraform means giving the key's full ARN. Stating the region is optional, as it is worked out from that ARN when left out. Two extra limits hold on Claude Platform on AWS: an alias ARN is not accepted, and the organization's own key has to be single-Region. The fields are `kms_arn` and `region`, under `provider_config.aws` in the Anthropic Terraform provider's `anthropic_external_key` resource, shown here with a sample ARN.

```terraform
resource "anthropic_external_key" "example_external_key" {
  provider_config = {
    aws = {
      kms_arn = "arn:aws:kms:us-east-1:111122223333:key/abcd1234-5678-90ab-cdef-000011112222"
    }
  }
}
```